# Post-incident review: a Claude Tag allow entry that removed access

**Summary.** In this example incident, Claude lost the ability to send `POST` requests to `status.example.com` after an administrator added a domain entry to a Claude Tag Bundle. A domain entry is a rule that allows or blocks Claude's network requests to named hosts. The Claude Tag API is in beta and is limited to Claude Enterprise organizations.

**Before the change.** Claude's requests, such as a `curl` command in the support channel, pass through Agent Proxy, Claude Tag's network layer. Agent Proxy forwards a request that an allow entry matches and refuses one that a block entry matches. No entry or credential matched this host, so Agent Proxy applied the network access setting of the channel's environment, the sandbox that Claude works in. That setting already permitted the host.

**The change.** The administrator ran this Python SDK call:

```python
import anthropic

client = anthropic.Anthropic()

domain = client.beta.organization.claude_tag.bundles.domains.create(
    "capp_011CZkZjLP1cWxj5EtMmdgbq",
    match={"hosts": ["status.example.com"]},
    action={"type": "allow"},
)

print(domain.id)
```

**Cause.** The call supplied hosts and nothing else, so the entry covered only `GET`, `HEAD`, and `OPTIONS` on port 443. Once an entry names a host and allows only some methods or paths, Agent Proxy stops falling back to the environment for that host and refuses the unmatched requests. Each `POST` was now an unmatched request.

**Follow-up actions.**

1. Check whether the environment already allows a host before adding an allow entry for it.
2. List every method and port that must keep working, including `POST` here, in the entry's match fields.
3. Test client certificates after such a change, because an allow entry for an already allowed host can break them too.